# Timeline: the life of an option in the Anthropic TypeScript SDK

The CLAUDE.md of anthropics/anthropic-sdk-typescript sets rules for each stage of an option's life.

**Design.** The author confirms that no existing option or function already does the job. If two settings could contradict each other, the author looks for one setting with more values that removes that state.

**Before release.** The name is reviewed before the helper (hand-written public code on the generated client) ships, because it can't change after release. Something never released is renamed outright, without a deprecated alias.

**In CI.** Where `detect-breaking-changes` runs, generated tests from a base are checked against the branch. The base is the `breaking-change-baseline` tag if the repository has one and `main` otherwise, and the job skips with neither. Where a separate next-release branch is also kept, a branch with its own commits uses the commit where it left that branch, and one of its own commits tagged `breaking-change-baseline-<name>` becomes the base.

**Deprecation.** A renamed or removed public name stays as a deprecated alias, as `toolUseBlock` does for `toolUse`, and the deprecation names its replacement. A retired option keeps working and is marked deprecated in the language's usual way. Failing when passed is allowed only if the old behavior can't be honored at all, which is why `unrestrictedPaths` on the environment worker throws.

**The next breaking release.** The retired option is removed at a major version, or a minor one below 1.0. Behavior changes users could depend on wait for this release or for a deprecation cycle. A maintainer decides on such releases, which are rare. For a small, technically breaking change, the PR describes the compatibility impact instead of asking for one.